While reviewing a teammate's Go pull request, Yusuf reads a function meant to pull a chatbot backend's account out of the staging workspace of their Anthropic organization. The teammate passed the account's ID as the string argument, matching the order of IDs in the URL.

Yusuf flags it, because the Anthropic Go SDK expects the other value. `client.Organization.ServiceAccounts.Workspaces.Remove` removes a service account from a workspace, and its positional string is the workspace ID, not the service account ID. The method calls DELETE /v1/organizations/service_accounts/{service_account_id}/workspaces/{workspace_id}, takes a body of type `anthropic.OrganizationServiceAccountWorkspaceRemoveParams`, and returns `*anthropic.OrganizationServiceAccountWorkspaceRemoveResponse`. Since both IDs are Go strings, the compiler does not catch the swap.

```go
// body is an anthropic.OrganizationServiceAccountWorkspaceRemoveParams
resp, err := client.Organization.ServiceAccounts.Workspaces.Remove(ctx, workspaceID, body)
if err != nil {
	return err
}
```